A person may read an instruction and find it harmless, while an AI agent might interpret it in a way that enables a very different result. That gap exists because agents must work out what their instructions mean and pick their own route to a goal. The resulting ambiguity is something attackers can exploit, a point that Anthropic makes about agent decision-making in "Zero Trust for AI Agents."